Siti sells handmade batik from a small studio and watches every ringgit. She has heard that Claude can read a business's books and draft entries for it, and she wants to know what she must sign up for, what it costs each month, and whether she can try it before paying.

The product she heard about is the Taokeh connector, which links Claude to one company in Taokeh, accounting software for Malaysian small businesses. It has one prerequisite: a Taokeh account, from taokeh.my.

On price, the connector is an add-on costing RM29/month. It is also included in the 14-day free trial, so Siti can open a Taokeh account and use the connector during those 14 days. In that time she can ask Claude about her sales or expenses and hand it a receipt to file as a pending draft.